**Q: I lost my Resumable Messages token and want to send a "please continue" message. Claude still knows about the half-written paragraph it stopped on, right?**

No, not by default. In Resumable Messages (beta on the Claude Platform), asking Claude to continue without a token means sending a `user` message after the turn's complete blocks, and the incomplete block is not something Claude sees. This holds for the supported models, such as `claude-opus-5-6` and `claude-sonnet-5-6`.

To make the partial text visible, copy it into a `text` block and place that block at the end of the `assistant` message. Prepare the rest of the turn before sending too: supply the needed `tool_result` blocks, and remove unskipped server or MCP tool calls with no result and `connector_text` blocks that no tool call or `fallback` block follows.